**Q: I've done patent assertion work for years. As I understand it, the ip-legal triage runs literal infringement first and only flags equivalents. Is that how it's built?**

That's right. The utility patent workflow of `infringement-triage`, a skill in the ip-legal plugin of Anthropic's claude-for-legal repository, begins by describing the accused product, process or method in technical detail and identifying the patents at issue. It then builds a claim chart for each independent claim, mapping it element by element to the accused product. Literal infringement is addressed first. The doctrine of equivalents (DOE) appears as a flag, as do indirect infringement (induced and contributory) and divided infringement. The skill never concludes, so the decision on each flag stays with the attorney.